Why not simply estimate from prior expectations what an untested Claude model tier will cost at a given effort level? One measured cost-reduction program supplies the answer: its early estimates were optimistic by roughly 2×. An estimate that low lets configurations slip under the cost bar set by the current passing configuration, so they stay in the search when they ought to be deferred. In the model × effort cost walk this failure is under-pruning, and measured token profiles are required in place of priors alone.